A seed company runs seasonal projects that go quiet for months. Its C# dashboard needs the name for one ID beginning with `claude_proj_`, but the project is absent from the lookup response for the current month.

The date range explains the gap. Get Chat Project Usage, the call that supplies names for `claude_proj_` IDs in Usage and Cost Analytics API project reports (beta, header `analytics-usage-cost-2026-08-24`), leaves out projects that had no chat activity between `starting_date` and `ending_date`. In C# and Go those parameters are `StartingDate` and `EndingDate`; in Java and PHP, `startingDate` and `endingDate`. The developer moves `StartingDate` back, as far as January 1, 2026, the earliest start allowed. If the project had chat activity outside the original range, the wider range can return its name.